**If I send a system message partway through a Bedrock Managed Agents session, does it overwrite the system prompt?**

It does not. A system message event sent through the beta Send Events endpoint on Amazon Bedrock is appended to the session's system context as a `role: "system"` turn, and the top-level system prompt stays in place. The event supplies privileged context for the turn it accompanies and for every turn after that.

Placement rules are strict. A request can hold at most one system message. It must be the final event in the `events` array, and it must come immediately after the `user.message`, `user.tool_result` or `user.custom_tool_result` that it accompanies. It is also supported only on models that accept mid-conversation system messages.